After two years of running integrations at a payments company, an engineer has drafted a proposal to change the Model Context Protocol (MCP). She asks whether the finance community group can sponsor it and approve the design.

The MCP Financial Services Interest Group (FSIG) cannot do that on its own. It does not independently sponsor SEPs, the proposals for standards-track protocol changes, and it does not substitute for a Working Group's delegated technical decision-making and delivery role. What FSIG does contribute is SEP input: problem statements, use cases, implementation experience and draft proposals, all in collaboration with the relevant Working Groups. Its exploratory solutions and extensions may also inform Working Group work. Her draft and her deployment experience are therefore useful material for FSIG to contribute jointly with the Working Group, while the technical decision stays with that Working Group.